**Copy edit: an internal wiki entry on EFS Safety Cases**

A teammate drafted four sentences about Enterprise Frontier Safeguards (EFS, in beta). Each one needed a correction before publishing.

*Draft:* "Safety Correspondence is another name for a Safety Case."
*Edit:* The term is broader. It groups Safety Cases, Safety Notices, and the Safety Case Responses that our team writes. Our team and Anthropic can both read it.

*Draft:* "A Safety Case quotes the conversation."
*Edit:* It quotes nothing. A Safety Case lists identifiers and details such as status, timestamps, policy categories, and any enforcement action taken, and it references the related Transcripts. Prompts and responses are readable in Transcripts, are encrypted alongside model reasoning in Sealed Safety Data, and are never part of Safety Correspondence.

*Draft:* "Anthropic may update our responses after reviewing them."
*Edit:* Anthropic can read Safety Cases and our Safety Case Responses in our bucket, and on Amazon S3 it does so through the review role. Its identities can't write a Safety Case Response or change one. That limit holds on Google Cloud Storage as well.

*Draft:* "Because cases go to our bucket, Anthropic keeps no record."
*Edit:* Anthropic keeps its own record of Safety Correspondence no matter where Safety Cases are delivered. Authorized Anthropic personnel can read that record, and it contains no prompts or responses.

*Approved text:* "Safety Cases, Safety Notices, and our Safety Case Responses together form Safety Correspondence, which never includes prompts or responses. Use a case's references to find the readable Transcript. Anthropic can read our responses but can't alter them, and it retains a record of the correspondence."